The `session.status_idle` branch of a Python loop sorts stop reasons when it follows Claude Managed Agents (beta) workflow runs, the executions of agent-written multi-agent programs. `requires_action` means keep reading, as does `end_turn` while `open_runs`, your dict of unfinished runs, has entries. `budget_reached`, `retries_exhausted` and `refusal` fall to the default case, which prints and exits, so add your own handling. Exiting on `retries_exhausted` happens even when the server is about to start a new turn by itself. `session.status_terminated` also ends the loop.

```python
for event in stream:
    match event.type:
        case "session.status_idle":
            match event.stop_reason.type:
                case "end_turn":
                    if not open_runs:
                        break
                case "requires_action":
                    pass
                case _:
                    print(f"Session idle: {event.stop_reason.type}")
                    break
        case "session.status_terminated":
            break
```